# Onboarding Letter: Finding `cache_control` in Our Claude Code

Welcome to the team. While reading our Python services you will meet prompt caching, the Claude API feature that lowers the cost of resending large context. It is switched on by a setting named `cache_control`, and you will see that name in two different positions.

Most of our calls pass it directly to `client.messages.create`:

```python
response = client.messages.create(
    model="claude-opus-5-6",
    max_tokens=16000,
    cache_control={"type": "ephemeral"},
    system="You are an expert on this large document...",
    messages=[{"role": "user", "content": "Summarize the key points"}]
)
```

This is automatic caching, the recommended approach. Don't search these requests for a marked block, because none exists. The last cacheable block of the request is picked for us.

A few calls put the setting inside a content block instead, which is manual caching:

```python
system = [{
    "type": "text",
    "text": "You are an expert on this large document...",
    "cache_control": {"type": "ephemeral"},
}]
```

The basic value, `{"type": "ephemeral"}`, reads the same in both positions. What differs is who chooses the block. When you write something new, start with the top-level argument, since it saves annotating blocks individually. Move to the block-level key only when you need fine-grained control over specific content.

You will also notice that some block markers have a second key, `ttl`, short for time-to-live. Nothing is wrong with the ones that lack it: the key is optional, and without it the lifetime is the default 5 minutes. Where we want an hour, the marker reads `{"type": "ephemeral", "ttl": "1h"}`. The `type` remains `"ephemeral"` in that case too.